**Q: We're moving a Claude Managed Agents workload from a cloud environment to a self-hosted one. What changes for memory stores, if anything?**

One thing changes: who materializes the store, meaning who turns it into files in the sandbox and carries edits back. In a cloud environment, Anthropic's infrastructure does that job. Once you self-host, it falls to your worker, the process you run that claims sessions. The worker downloads each attached store into the sandbox and syncs the agent's changes back to the store.

Session creation stays the same, with the stores listed in `resources`. The new work is on your side: you need a worker that can mount memory stores and a host prepared for it. The feature is in beta on the Claude API.